**Capping an experiment without capping production**

A sports news site runs its match recap generator in production and a headline experiment on the side. The developer wants the experiment's costs bounded while recaps keep flowing. Both currently run in the Default Workspace on Claude Models on Google Cloud (Anthropic managed), the Anthropic-run Claude API reached through a Google Cloud project.

A workspace spend limit restricts the spend of one workspace, and it can be set for any workspace except the Default Workspace. The experiment therefore needs to run in a different workspace. Workspaces are available in the Claude Console and through the Admin API.

With the experiment moved, the developer goes to `platform.claude.com/spending/spend-limits` in the Claude Console and sets a limit for that workspace, adding at least one recipient for spend limit emails. At the limit, requests return the spend limit error.